Streamed output from the Claude API can be processed piece by piece. Streaming means the model begins returning its response before the full output is complete, and once it is enabled an application can act on each part at the moment it arrives. Typical uses are updating the user interface with the newly received text and performing other tasks in parallel while the remainder of the response is still being generated.